Choosing a model for an agent session starts with confirming that its ID is supported. Among Haiku models the options are `claude-haiku-5-5` and `claude-haiku-4-5-20251001`. Sonnet offers `claude-sonnet-4-6`, `claude-sonnet-5`, `claude-sonnet-5-5`, and `claude-sonnet-5-6`. For Opus, pick from `claude-opus-4-5-20251101`, `claude-opus-4-6`, `claude-opus-4-7`, `claude-opus-4-8`, `claude-opus-5`, `claude-opus-5-5`, or `claude-opus-5-6`. Those thirteen IDs are the Haiku, Sonnet, and Opus models that work with the Claude Managed Agents beta.